Working on a train, a technical writer has Claude Code draft release notes. The last sentence lands just as the carriage enters a tunnel and the connection dies. He expects an error, yet the turn simply ends, and he wonders whether the draft can be trusted as whole.

Claude Code handles this case on purpose. When a server error, dropped connection or stall happens after Claude has finished the response, it keeps the complete response and ends the turn normally, without the notice `The response above may be incomplete.` that marks a response cut off partway.

Older versions behaved differently. Before v2.1.222, Claude Code showed that notice when the connection dropped or stalled after the response finished, and it reported the turn as an error.